Adding one tool or one MCP server to a Claude Managed Agents session on Amazon Bedrock means sending the complete list, existing entries included, because the array in the request overwrites the old one. A list left out of the request stays as it is, and a list sent as `[]` or null is emptied. These full-replacement rules govern `agent.tools` and `agent.mcp_servers` in the beta Update Session endpoint, `POST /anthropic/v1/sessions/{session_id}`, which requires that the session is not running for agent changes. To remove all MCP servers and keep the tools:

```json
{"agent": {"mcp_servers": null}}
```